**`Authorization`: the default swap header**

`Authorization` is the only request header in which the egress gateway of self-hosted Claude Managed Agents replaces a credential placeholder with the real secret, unless you configure more. To allow additional headers, list them in the setting `egress.swap_header_names`, and include `Authorization` in the same list. For the Docker Compose stack, the list goes in `CMA_EGRESS__SWAP_HEADER_NAMES` in `.env`. The gateway never writes a secret into a URL or a body.